A triaged subpoena and its analysis end up side by side in one folder of the claude-for-legal configuration directory. The analysis is the file `triage.md`, and the subpoena is present as a copy or a link called `incoming.[ext]`. Both sit under this path:

```
~/.claude/plugins/config/claude-for-legal/litigation-legal/inbound/[slug]/
```

The skill that tells Claude to create these two files is `/subpoena-triage`, part of Anthropic's litigation-legal plugin.